An email-triage product handles a steady stream of Claude requests around the clock in one busy workspace. Its engineer plans to switch safeguards on in place and figures any hole in the access log will close by itself after a short wait.

The hole can last longer. Access Transparency is a Compliance API record of access to your data by Anthropic personnel, and turning on Enterprise Frontier Safeguards (EFS) turns it on for the workspace. When the workspace already carries traffic, requests sent soon after that moment can remain uncovered for as long as they're kept.

Moving the traffic to a new workspace avoids this lasting gap, although recording in a new workspace can still start up to 2 hours after Access Transparency turns on. This applies to platforms offering EFS on Claude Platform, Claude Platform on AWS, and Claude Models on Google Cloud (Anthropic managed).